Two routes led to preview access in July 2024: a customer could contact their AWS account team, or submit a support ticket in the AWS Management Console. What they received was text-based, handled context lengths up to 32K tokens, and was offered in the US West (Oregon) AWS Region, with vision capabilities planned for the future. These were the launch terms Anthropic announced on July 10, 2024, for fine-tuning Claude 3 Haiku in Amazon Bedrock.